**Where a thinking block's producing model is recorded**

If Claude Opus 5 writes reasoning on one turn and Claude Fable 5.1 receives it on the next, the Claude API has to tell which model produced that reasoning. The information travels with the `thinking` block itself. Next to the conversation record and the thinking block that came before, the identity of the producing model is recorded in the block's `signature`.